Keeping one unreliable site out of Claude's search results, while leaving other sites available, calls for `blocked_domains` on the Messages API web search tool. The opposite need, results drawn only from sites such as `["example.com", "trusteddomain.org"]`, calls for `allowed_domains`. A developer has to pick one approach per request, since the fields are mutually exclusive and sending them together causes a 400 error.

```json
{
  "type": "web_search_20250305",
  "name": "web_search",
  "blocked_domains": ["untrustedsource.com"]
}
```